**`owner_type` and `source` filters**

`owner_type` and `source` are optional query parameters that narrow List Plugin Marketplaces in the Claude API's Plugins API for Claude Enterprise. `owner_type=organization` keeps the organization's marketplaces, and `owner_type=user` keeps members' personal ones. `source=manual` selects marketplaces whose Plugins are uploaded, while `github`, `gitlab` and `public_git` select those synchronized from a Git repository. The value `directory` stands for Anthropic's catalog, which this endpoint never lists.

```bash
curl "https://api.anthropic.com/v1/organizations/plugin_marketplaces?owner_type=organization&source=github" \
    -H 'anthropic-version: 2026-10-21' \
    -H "Authorization: Bearer $ANTHROPIC_API_KEY"
```